`claude-sonnet-4-5-20250929` is the model ID of Claude Sonnet 4.5, and two dates applied to it. Its deprecation was announced by Anthropic on September 30, 2026, and its retirement on the Claude API was scheduled for November 30, 2026. For applications that called this ID, the recommended migration target was Claude Sonnet 5.5 (`claude-sonnet-5-5`).